Contradictions, drifted specifics and skipped gaps worth naming are the three problems that a setup interview can leave in a student's answers. To catch them, Anthropic's law-student plugin, part of the claude-for-legal repository, puts a review step between the interview and the writing of the config file. Claude is instructed to go back through all the recorded answers, in the order they were given, before anything is saved. The skill that contains this step is `/law-student:cold-start-interview`.